**The `MessageBatchResult` enum (Claude API Rust SDK)**

`MessageBatchResult` is the type of the `result` field on each result line of a Claude message batch in Rust. `Succeeded(result)` carries the reply in `result.message`, and `Errored(result)` carries the failure in `result.error`. The remaining cases are canceled or expired requests, which a catch-all arm identifies by calling `.kind()`.

```rust
let id = line.custom_id;
match line.result {
    MessageBatchResult::Succeeded(result) => println!("[{id}] {:?}", result.message.stop_reason),
    MessageBatchResult::Errored(result) => {
        eprintln!("[{id}] {:?}", anthropic::ErrorEvent::from(&result.error).kind());
    }
    other => eprintln!("[{id}] {}", other.kind()), // canceled or expired
}
```